`ant auth login` starts in the terminal and continues in the browser, which the `ant` CLI opens for you.

```bash
ant auth login
```

At your first sign-in you pick an organization, a step that applies only when you belong to more than one, and after that a workspace. The CLI finishes by storing a Claude API access token on your computer for the workspace you picked.